**What the Wrike plugin for Claude says it does with chats**

The Wrike plugin for Claude, according to its marketplace listing, turns chats into three kinds of output: projects, tasks and timelines. The listing says these are things a user's team can see and execute. It also names three actions available through the plugin: pulling in meeting notes, assigning owners and setting due dates. All of this happens, in the listing's words, "without switching tools".